Daniel, a paralegal preparing files for a transaction, has documents to add, a few sitting in the wrong place, and several with unhelpful names. He wants to know whether an assistant can deal with the files themselves.

The Claude marketplace listing for the DocSend connector, which connects Dropbox DocSend to Claude, includes six tools for handling content in DocSend Spaces:

```
upload_file_to_space
request_space_upload
move_space_content
rename_space_content
read_document
list_space_content
```

The names line up with Daniel's list. `upload_file_to_space` and `request_space_upload` concern uploads, `move_space_content` concerns misplaced items, and `rename_space_content` concerns names. `list_space_content` and `read_document` cover listing a Space's content and reading a document. Daniel would describe what he needs in natural language, and the connector lets Claude work with his authorized content while respecting his existing access controls.